**Q: I pre-warm the prompt cache by sending `max_tokens: 0`. I assumed that would work once I turned on a thinking budget for Claude Opus 4.5, but I get a 400. Why?**

That combination is rejected. With extended thinking on the Claude API, meaning thinking type `"enabled"` with a fixed `budget_tokens`, a request that sets `max_tokens: 0` returns a 400 error. Cache pre-warming, which loads the prompt cache ahead of real traffic with such a request, therefore isn't possible with extended thinking. The restriction belongs to the mode and isn't specific to Claude Opus 4.5, so switching to Claude Haiku 4.5 with extended thinking on would produce the same error.